**`redirect` as a disabled reason**

`redirect` is the `state.reason` type that the Claude API gives a telemetry destination (an OpenTelemetry endpoint registered for an organization) after the endpoint answers a delivery with a 3xx status. The API never follows redirects, and one such answer is enough to disable the destination at once.

```json
"state": {
  "type": "disabled",
  "reason": {
    "type": "redirect"
  }
}
```